**Which entries Claude sees when it lists memory**

Items whose names begin with `.`, the `node_modules` folder and anything more than 2 levels down stay out of the recommended listing. Each remaining entry gets a readable size, a tab and its path, as in this tool result content:

```text
Here're the files and directories up to 2 levels deep in /memories, excluding hidden items and node_modules:\n4.0K\t/memories\n1.5K\t/memories/customer_service_guidelines.xml
```

Larger sizes look like `5.5K` or `1.2M`. Your client-side handler produces this output when the Claude API memory tool's `view` command targets a directory.